# How to draft month-end variance commentary in Claude Cowork

Variance commentary explains which financial lines moved in a period and why. Claude Cowork can write it from a finance team's actuals, comparing them with the prior period and with budget. Claude Academy's "Explain a variance" use case, a Finance workflow, puts the job at about 10 minutes.

**1. Add the Finance plugin if you can.** The plugin ships with `/variance-analysis` and seven other close-week skills. It is optional. If your admin manages plugins and Finance isn't available yet, skip this step, because the prompt below works without it.

**2. Gather the files.** Drag the actuals, the prior period, the budget and the chart of accounts into one folder on your machine. A March close folder might hold:

```
FY26-Close / March
  actuals-mar-2026.xlsx
  actuals-feb-2026.xlsx
  budget-FY26.xlsx
  chart-of-accounts.pdf
```

**3. Point Cowork at the folder.** It becomes the working folder, which Cowork reads from and writes the narrative back to.

**4. Paste the prompt.**

```
Draft this month's variance commentary for the monthly review. Compare actuals to last month and to budget, and for every line that moved more than 10% or $50K explain what moved and why, in plain English for a leadership audience. Write it to the close folder.
```

**5. Find the output and audit it.** This prompt names a folder and no particular file, so Cowork creates the draft in the working folder for you to check. If you want an existing document updated, name that specific file in the prompt and Cowork edits it.